A ferry operator's timetable chatbot calls the Claude API through a wrapper function that nobody has opened since launch. The developer has freshened the prompt wording and is ready to log results for a cost-reduction search.

The wrapper needs inspection too. The opening audit of a cost search covers request configuration as well as prompt text, because legacy request parameters corrupt every later comparison just as dated instructions do. Each parameter gets checked against the current API surface before any result is recorded. Thinking settings show why: in a measured migration, a dated budget-tokens shape was rejected at the field level on every current model, while an older form that still runs everywhere inflated cost without any error. Numbers logged before this check would mix those effects into what looks like model differences.